**Copywriter here, not a developer. What goes on the page people see before they sign up with Claude from our connector? Surely they know who we are by then.**

They might not. The optional Continue with Claude page is what your site can show when Claude's request includes `idp_hint=claude`, before the person goes to Claude's approval page. It needs a single button, labeled with any one of the allowed phrases for signing in with Claude, and it needs your product's name. The name matters because a visitor could come from a plugin, meaning a bundle of connectors and tools, that somebody else published. Signing in with Claude is a Beta Service, and its behavior can change.